Before writing any code for a sports newsroom's match-report generator, a backend developer lists what each request must carry. The agent is supposed to polish a report until it meets the editors' style checklist, and he needs to know whether anything has to be switched on first.

One thing does. The feature is outcomes in Claude Managed Agents, in which a grader checks the agent's work against a rubric until the target is met. It is in beta on every model and requires the beta header `managed-agents-2026-04-01`, spelled exactly that way.

The same value appears again when he collects the finished report. The agent writes output to `/mnt/session/outputs/`, and filtering the Files API list by `scope_id` also requires this header. In the Python SDK he passes it explicitly through the `beta` namespace:

```python
files = client.beta.files.list(scope_id=session.id, betas=["managed-agents-2026-04-01"])
for file in files:
    print(file.id, file.filename)
```